A podcast network wants Claude to draft show notes from transcripts. It has picked the Google Cloud offering that Anthropic manages, and its Go developer assumed that the `vertex` package from an earlier project would apply.

That package is for the Google-managed offering. Claude Models on Google Cloud (Anthropic managed) uses the `googlecloud` package of the Anthropic Go SDK, and its client is in beta.

```go
import "github.com/anthropics/anthropic-sdk-go/v2/googlecloud"
```

```go
cfg := googlecloud.ClientConfig{WorkspaceID: workspaceID}
```

After putting the network's workspace ID in `workspaceID`, the developer constructs the client with `googlecloud.NewClient(ctx, cfg)`, passing a context and the `googlecloud.ClientConfig` value. If the team prefers to keep the ID in its deployment settings, the `ANTHROPIC_GOOGLE_CLOUD_WORKSPACE_ID` environment variable can carry it in place of the `WorkspaceID` field.